**What a custom chat component receives in the email agent proposal**

An interactive component, such as a calendar view in the Claude Agent SDK email agent demo's chat interface, needs data to draw and a way to ask for something to happen. An undated design proposal for the demo supplies one prop for each need. The data arrives as `state: T`, the typed UI state. Requests go out through this TypeScript callback, which names an action and passes it parameters:

```typescript
onAction: (actionId: string, params: Record<string, unknown>) => void;
```

The callback hands no result back to the caller. Together these two members make up the proposed interface `ComponentProps<T = unknown>`.